A backend engineer named Tobias works at a logistics firm whose services are not written in Python. He has found the Claude Cookbooks, Anthropic's collection of code and guides for building with Claude, and has two questions before he spends an afternoon on them: what does he need to have ready, and will the examples be useless for his stack? The prerequisites in the README of anthropics/claude-cookbooks answer both. To make the most of the examples, he needs a Claude API key. The code examples are primarily written in Python, but the concepts can be adapted to any programming language that supports interaction with the Claude API. Tobias can therefore get a key, study how the Python examples work, and carry the same ideas over to his own language, provided it can talk to the API.